**Q: What does the standard Kubernetes recipe for Claude Code self-hosted runners look like, and can I deploy it unchanged?**

It's a Deployment called `claude-runner` in the `claude-runners` namespace, with 3 replicas and `terminationGracePeriodSeconds: 90`. The Secret `claude-runner-environment-secret` is mounted read-only at `/etc/claude`, and the container args are:

```yaml
args:
  - self-hosted-runner
  - --environment-secret-file
  - /etc/claude/environment-secret
  - --capacity
  - "4"
  - --base-dir
  - /workspace
```

One thing to add: the manifest defines no CPU or memory `resources` for the runner container. Supply a block sized for your capacity, which means one session's values multiplied by `--capacity`. For production hardening, `--capacity 1` in fresh per-session containers is recommended. Self-hosted environments are in public beta on Team and Enterprise plans.